While tidying a podcast-scripting chatbot, a teammate proposes deleting the marker on the long style guide at the top of the request, since the newest message already carries one. Hosts often leave the chat idle while they record a segment.

The multi-turn prompt caching pattern for the Messages API keeps both markers. Each `cache_control` field sets a cache breakpoint. The one on the final message caches the conversation incrementally. The one on the system message covers idle gaps: if the system message is evicted from the cache after more than 5 minutes without use, the next request adds it back.

In the Python SDK:

```python
response = client.messages.create(
    model="claude-opus-5-6",
    max_tokens=1024,
    system=[
        {
            "type": "text",
            "text": "...long style guide",
            "cache_control": {"type": "ephemeral"},
        }
    ],
    messages=[
        # ...conversation so far
        {
            "role": "user",
            "content": [
                {
                    "type": "text",
                    "text": "Write the intro for segment three.",
                    "cache_control": {"type": "ephemeral"},
                }
            ],
        },
    ],
)
```